Your application's own traffic is the raw material when Claude Code investigates lost `thinking` blocks. A few multi-turn sessions are captured, and each request is compared with the one after it to list where the code alters the prefix (`system` prompt, `tools`, earlier messages). Those sessions are then replayed using `"drop_block"`, at normal Messages API rates and with your approval, to show the affected conversations, the turn, and the reason. These two stages are called Find and Measure, within the `claude-api` skill's `/claude-api preserved-thinking-migration` subcommand.